`StopFailure` is a Claude Code hook event, meaning a point in the session's lifecycle where a user-defined handler runs automatically. It fires in place of `Stop` whenever an API error ends the turn. Typical handlers write the failure to a log, send an alert, or start a recovery action. The event offers no decision control: whatever the handler prints and whichever exit code it returns, Claude Code disregards it. The one exception is the `terminalSequence` output, which Claude Code still honors.